A user who has a Zoom app idea but has not yet settled on a Zoom product or build path can be routed to the right ones by Claude's Zoom plugin. The plugin has 15 explicit slash workflows, each implemented as a skill under `skills/`, and the one that handles this first step is `/start`. The idea is typed after the command, as in the README's meeting assistant example:

```text
/start Build an internal meeting assistant that joins calls, extracts action items, and stores summaries
```